Developers who want help securing software while they are still building it, and security teams who need to understand and act on risk throughout an organization, are the two groups served by one Claude marketplace entry. It works by putting Mend.io's AppSec intelligence, meaning its application security intelligence, directly inside Claude. That entry is called Mend AppSec MCP.